Budget season is approaching, and a program director at a large insurer has to justify another year of funding for AI agents already running in several departments. He has anecdotes from happy users but no numbers for the finance committee.

Anthropic's financial services guide to building autonomous AI agents covers this in Phase 3 of its roadmap, scaling across the enterprise, under the heading "Measure real impact." It says institutions should track three things: operational errors, response times and compliance scores. The guide links measurement to funding, advising institutions to show concrete ROI (return on investment) to secure continued investment.

For the director, that means collecting error, response time and compliance figures for the deployed agents and using them to present a concrete return to the committee.